`zoom_commerce:read:file:admin` and `zoom_commerce:write:file:admin` are the two granular OAuth scopes for the Zoom Commerce Platform API, according to the scopes reference in the Zoom plugin for Claude (anthropics/knowledge-work-plugins). The read scope covers two endpoints: getting details of all files associated with a quote or deal registration, and downloading a file associated with one. The write scope covers a single endpoint, which uploads an attachment PDF file in the context of a deal registration or quote.